# Briefing: Browser Microphone Transcripts with Zoom Scribe

**Subject.** The `scribe` skill in the partner-built Zoom plugin for Claude describes a way for a web page to capture microphone audio and show transcript updates every few seconds without switching to RTMS, which the plugin reserves for live media streams.

**Background.** The pattern reuses fast mode, the Zoom Scribe mode that the skill recommends when a user uploads one file and expects an immediate transcript. Ordinary on-demand uploads in fast mode commonly feed post-call summaries, ticket enrichment, searchable clip libraries, and internal review or handoff notes. The microphone pattern sends many small files through that mode, one after another.

**Mechanism.**

1. The browser records microphone audio with `MediaRecorder`.
2. Every 5 seconds, the browser flushes one chunk.
3. The backend takes each chunk as a normal fast-mode upload through the async wrapper.
4. The frontend polls by request ID and appends the transcript chunks in order.

**Warnings.** The skill calls this approach "pseudo-streaming over repeated file uploads." The transcript on the page grows in steps, and each step comes from a separate uploaded file. For that reason the skill says that the pattern is best kept as a lightweight demo or a constrained fallback. It also tells developers not to choose the pattern first for a true live-transcription product.

**Alternative.** When a project truly requires live media stream ingestion, or needs continuous audio at lower latency, the skill's instruction is to route to `rtms`.